# Troubleshooting: a Claude Code plugin won't install

These entries cover messages that Claude Code shows while it installs or updates a plugin or a marketplace. Claude Code's runtime errors apply in the CLI, the Desktop app and cloud sessions, because all three wrap the same CLI.

**`Couldn't finish the checkout. Run with --debug.`**

This message appears for a plugin or a marketplace and doesn't name the cause. Start a session that writes a debug log to a file:

```bash
claude --debug-file <path>
```

In that session, open `/plugin` and repeat the install or update that failed. Then read the log at the path you gave, and look there for the cause.

**`npm did not load the script that saves it`**

The plugin comes from npm. Use npm 7 or later on Node.js. Check also whether a script wraps npm on your machine. If one does, change that script so that it passes on the `NODE_OPTIONS` value it receives.

**`An npm plugin source must name a registry package`**

A plugin whose source is npm has to name a registry package, and this source doesn't. The problem lies in what the source names, whereas the previous entry concerns the npm version or a wrapper script.

**`because it's from a known malware source`**

Claude Code can show this wording for a skill, a plugin or a folder. The message carries its own fix, so read it to the end and follow what it says.